**Q: A page Claude published as an artifact calls a connector. If a redeploy through the TypeScript Agent SDK doesn't mention the connector again, does the page lose it?**

It keeps it. The `Artifact` tool's `capabilities` field declares the runtime capabilities a published page uses, keyed by capability name, such as the connectors it may call. Omitting the field on a redeploy preserves the stored declaration. Clearing it takes an explicit empty object:

```json
{ "file_path": "page.html", "url": "<existing artifact URL>", "capabilities": {} }
```

The artifact service validates declarations and rejects a publish that names a capability the account can't use or gives one an invalid config. The field requires Agent SDK v0.3.235 or later. `Artifact` is off by default in Agent SDK sessions, and API-key sessions can't publish.